**Q: The arrow keys used to flip through my earlier side questions in Claude Code and now they don't. What are the keys?**

Claude Code 2.1.257 changed the keys for browsing `/btw` history, the record of your recent side questions. Plain `←` and `→` were replaced by `Shift+←` and `Shift+→`. The bracket keys `[` and `]` work as an alternative pair. With either pair, you step through your recent side questions and back to the live answer. If you were used to the bare arrows from an earlier version, hold Shift with them or switch to the brackets.